Group sharing for skills on Claude Enterprise, in beta since August 13, 2026, draws on the groups an organization already uses. Access to a shared skill tracks each group's membership as that membership changes. Only direct members of a group count, which means nested groups coming from the organization's identity provider are ignored.